Late one evening, a nanny learns that the family she works for expects her to stay extra hours from now on. She has no coworkers in the house, she is unsure how to raise the matter, and she is nervous about asking anyone she knows.

Moments like this are the reason for Ask Aya, the AI support system that the National Domestic Workers Alliance (NDWA) built on Claude. Alistair Stephenson, NDWA's Chief Strategy and Impact Officer, told Anthropic that Ask Aya is "built by and for domestic workers." In his account, it exists to help a nanny, a cleaner, or a home care worker navigate a hard workplace moment and self-advocate, meaning speak up on their own behalf, when they are alone, unsure, or afraid to ask someone else.